Oskar has load summaries from two places: some saved from the MCP Inspector CLI and others printed by mcpdo, the Inspector client that runs `tools/call --load` against an open connection inside its daemon. Their JSON looks different, so he started writing a converter before using one as the reference for later runs.

He can drop the converter. `--load-baseline` accepts either JSON shape: the CLI's `{ "result": … }` envelope, or the bare summary that mcpdo and a piped run print.

The Inspector reads the file before anything connects, so a bad one is caught without touching the server. Two cases exit `1` with `load_baseline_invalid`: a file that isn't a summary, and a baseline run that stopped early. A summary from a run Oskar interrupted with Ctrl+C falls in the second group, so he needs one from a completed run.